**`read:compliance_user_data` stops at retrieval**

`read:compliance_user_data` is the Compliance Access Key scope that covers retrieving claude.ai chats, files, and projects through the Claude Compliance API, for Claude Enterprise organizations. It doesn't extend to removal. A key holding this scope alone can't call Delete chat, Delete file, Delete project document, or Delete project. Each of those four also requires `delete:compliance_user_data`, which is granted separately from the read scope when the key is created in claude.ai. Deletes made with that second scope are permanent.